Alter Domus's technology organization, led by Chief Technology Officer Demetry Zilberg, made one decision early in the fund administrator's adoption of Claude. It would not let each team stand up its own AI tools. Anthropic's case study says the company chose to build one platform that every product sat on top of, with one set of guardrails, one place where every AI call is governed, and one library of what has been built.